**Since a session on a self-hosted environment is a cloud session, I figured I should pass `--cloud` alongside `--environment`. Sometimes Claude Code rejects it, though. What's the rule?**

It depends on what follows `--cloud` when the two flags appear together:

- **A session ID or URL:** rejected.
- **A description, in a non-interactive run:** rejected.
- **A description, from a terminal:** accepted. The description serves as the task, in place of a positional prompt.
- **Nothing (a bare `--cloud`):** treated as if it were absent.

In a CI script, then, leave `--cloud` off the dispatch command and pass the task as the prompt: `claude -p "<prompt>" --environment <environment-id>`. The `--environment` flag needs Claude Code v2.1.224 or later. Self-hosted environments are in public beta and available on Team and Enterprise plans.